**If Test setup goes green, my hand-built EFS roles must have the right policies, correct?**

A pass doesn't establish that. **Test setup**, the check in the Claude Console's **Connect storage** dialog for Enterprise Frontier Safeguards (EFS, beta) customer-owned storage on Amazon S3, does not read the permissions or the trust policy of any IAM role. If you made the roles with your own tooling, that comparison falls to you. Go through all seven roles one at a time, and check both the trust policy and the permissions against the CloudFormation template that you downloaded from the **Create in AWS** step.